**Is Events part of core MCP now? I figured any up-to-date client and server would support it automatically.**

MCP Events (`io.modelcontextprotocol/events`) is an official extension to the core MCP specification, and it is in Beta. Nothing turns it on automatically: it requires protocol revision `2026-07-28` or later, plus explicit opt-in from both the client and the server. The two sides opt in through the standard MCP extension negotiation mechanism, with the server advertising the identifier in its `server/discover` capabilities and the client declaring it in its per-request capabilities.

The specification lives in the [modelcontextprotocol/ext-events](https://github.com/modelcontextprotocol/ext-events) repository, and SEP-3415, which is Final, gives the design rationale.